Two complaints have similar totals in Ingrid's support data for the quarter: confusing invoices and failed exports. As engineering manager she can staff only one fix this sprint, and the raw counts don't help her choose.

Trend analysis in a feedback analysis workbook created by Claude addresses this. Claude tracks both the absolute numbers and the rate of change, which reveals the velocity and direction of each issue. A complaint mentioned 5 times three months ago and 40 times last month tells a different story from one that has held steady.

Ingrid gives Claude her feedback, asks for a workbook organized by theme and opens the trend analysis. There she can see whether either complaint is climbing quickly while the other stays level, and weigh that alongside the totals.